Canceling a Claude subscription or deleting a Claude account does not return the money spent on pay-as-you-go credits, and credits that were already consumed are never paid back. Local law that requires a refund and cases of fraud are the exceptions. This is the refund policy for usage credits on Pro, Max, and Ultra plans: purchases are non-refundable. Separately, certain account transitions, like moving a personal account to an organization, do refund credits that were bought directly from Anthropic.